Group mappings in Claude Enterprise tie identity provider (IdP) groups to member roles, and the mapped role determines where permissions come from. Members in IdP groups mapped to "Custom" follow the permissions of the custom roles assigned to their groups in Claude. Members in IdP groups mapped to User follow the organization-level capability settings. When one member is in groups across both mappings, "Custom" takes precedence.